**Handing a declined Claude Opus 5.5 call to Claude Opus 4.8 from Python**

Should Claude Opus 5.5 refuse this fast mode request, the Python client retries it on Claude Opus 4.8 at standard speed, and the printed `response.model` shows which of the two answered.

```python
from anthropic import Anthropic, BetaRefusalFallbackMiddleware

fallback = BetaRefusalFallbackMiddleware([{"model": "claude-opus-4-8", "speed": None}])
client = Anthropic(middleware=[fallback])

response = client.beta.messages.create(
    model="claude-opus-5-5",
    max_tokens=1024,
    speed="fast",
    messages=[{"role": "user", "content": "How do I prevent buffer overflows in C?"}],
)
print(response.model)
```

The slower retry comes from `"speed": None`, which removes `speed`. The pattern is called client-side fallback, and `BetaRefusalFallbackMiddleware` in the Anthropic Python SDK implements it.